**Case study: five products, one signing-algorithm audit**

An agency maintains five client products, each with its own Sign in with Claude app. Signing in with Claude is in beta. Before launch, an engineer audits whether each product's authentication stack will accept the ID tokens that Anthropic signs. Nobody has touched the algorithm setting in the Claude Console, so all five apps receive ES256 tokens. RS256 is the only alternative Anthropic offers, and it applies only after an explicit switch.

**Product 1, `openid-client` v5.** The engineer sets `id_token_signed_response_alg` to `ES256` in the client's metadata.

**Product 2, NextAuth.js v4.** The same name and value apply, but they belong in the provider's `client` option.

**Product 3, Spring Security.** The team configures a resolver that returns ES256 as the expected algorithm, following Spring's Advanced Configuration material for OAuth 2.0 login.

**Product 4, WorkOS.** The fix is in WorkOS itself: in the OIDC connection's **Advanced settings**, the WorkOS **ID token signing algorithm** is set to ES256.

**Product 5, a service with no ES256 verification.** No setting on the service can help, so this app is switched to RS256. Someone with the Admin role in the Claude Console organization opens the app from the OAuth apps page (https://platform.claude.com/customers/oauth-apps), selects **RS256** for **ID token signing algorithm** on the **Settings** tab, and clicks **Save changes**.

The audit ends with four products adjusted in their own library or service and one app changed in the Claude Console.